When planning network access for a proxy that acts as a Google Cloud service account, account for one plain HTTP destination and several HTTPS ones. The metadata server is reached over HTTP. HTTPS traffic goes to `secretmanager.googleapis.com` and to whichever token hosts appear in the credential file, for example `sts.googleapis.com`, `iamcredentials.googleapis.com`, or `oauth2.googleapis.com`. Private Google Access carries these calls. They are the connections that Claude Code's self-hosted Agent Proxy uses for its Google Cloud identity.